**Automatic Node.js dependency installation for marketplace plugins**

Automatic dependency installation is something Claude Code does for a plugin installed from a marketplace. When it caches the plugin, it installs the plugin's eligible Node.js package dependencies. The plugin author therefore may not need to install them. The behavior covers eligible dependencies only, and an author who still needs an install step can use a `SessionStart` hook that runs `npm install` in `${CLAUDE_PLUGIN_DATA}`, the plugin directory that survives updates.